Two of the sanity checks in the report-builder skill, from Anthropic's Small Business plugin, concern grouped rows. The empty groups check says that a location with no sales in the period should appear with a zero and not vanish, because a disappearing row reads as a data problem. The check on totals says that if the grouped rows don't sum to the total, Claude should say so rather than publish a number it can't defend.